Research notes for an attorney, not client advice: that is the scope recommended for a registered patent agent's substantive IP work outside patents. The reason given is UPL risk, meaning unauthorized practice of law, which arises for an agent who is registered to practice before the USPTO but is not a licensed attorney. Users who select the patent agent role hear this warning during setup of Anthropic's ip-legal plugin, from its `cold-start-interview` skill in the claude-for-legal repository.